**Which effort level matches my old thinking budget?**

*We used `budget_tokens: 10000` for months. I'm switching to adaptive thinking and figured there must be a lookup from budget to effort level. What's the equivalent?*

Don't translate the budget into a level. With adaptive thinking in the Claude API (`thinking: {type: "adaptive"}`, supported on Claude 4.6 and later models and Claude Mythos Preview), thinking depth is controlled by `output_config.effort`. The Java and PHP SDKs call it `outputConfig.effort`, and C# and Go call it `OutputConfig.Effort`. Begin with Anthropic's recommended effort levels, then compare levels on your own evaluations. In Python, with `high` purely as an example:

```python
thinking={"type": "adaptive"},
output_config={"effort": "high"},
```

Effort guides how deeply Claude thinks without guaranteeing a token count. For a hard ceiling, use `max_tokens`.